# Comparing Browser Requirements by Goal in the Zoom Meeting SDK for Web

Which browsers a Zoom Meeting SDK for Web app should target depends on the goal. The browser-support reference in the Zoom plugin for Claude, at `partner-built/zoom-plugin` in anthropics/knowledge-work-plugins, gives separate recommendations for three goals.

| Goal | Browsers | SharedArrayBuffer | Safari note |
|---|---|---|---|
| Maximum compatibility | Chrome or Edge on desktop | Enable the headers for HD features | Test on iOS Safari for mobile users |
| Virtual backgrounds | Chrome, Edge or Firefox, desktop only | Ensure it is enabled | Safari users won't have the feature |
| Sending a screen share | Desktop browsers only | Not part of this recommendation | Client View needs macOS Sonoma and Safari 17+; Component View works on earlier versions |

Client View and Component View are the SDK's two views. The headers that SharedArrayBuffer needs are the COOP/COEP headers.

All three rows point toward desktop browsers, yet they treat Safari differently. For screen sharing, desktop Safari is usable under conditions that depend on the view. For virtual backgrounds, Safari is excluded. For general compatibility, iOS Safari is a testing target. The maximum compatibility advice has one item that the table does not hold: provide fallback messaging for unsupported features.

Two capabilities fall outside the comparison because no browser choice supplies them. End-to-end encryption (E2EE) is not supported on any web browser, and a participant joining from the web cannot be remote-controlled, since browsers don't support this. Chrome and Edge on desktop share these two limitations with every other browser.